**Worked example: a cap table customer prepares for a financing discussion with Carta and Claude**

Consider a finance lead at a private company that is a Carta cap table customer. A cap table, or capitalization table, records who owns the company's equity. The finance lead wants to understand current ownership and how a new round of funding might change it.

The starting point is the Claude marketplace. Carta's page there, claude.com/marketplace/plugins/carta, offers an "Add to Claude" link and describes Carta as "The connected ERP and legal platform for private capital," with ERP meaning enterprise resource planning.

Once Carta is added to Claude, the finance lead's requests can follow the capabilities that the listing gives for cap table customers:

- **Present position.** The lead asks Claude to pull cap table ownership and stakeholder details.
- **Valuation.** Next comes a request for the company's 409A valuations, which are appraisals of a private company's common stock.
- **A possible round.** The lead then asks to model a pro-forma round, that is, a hypothetical financing worked through on the existing ownership figures.
- **A possible exit.** The last request is to analyze exit scenarios, such as a sale of the company.

The tools named for the Carta integration number nine. The two whose names mention the cap table are `cap_table_chart` and `cap_table_healthcheck`. The other seven are `welcome`, `discover`, `fetch`, `list_contexts`, `set_context`, `list_accounts` and `get_current_user`.